**`run_workflow`: limits and failure isolation**

`run_workflow` performs the fan-out in Anthropic's Python orchestration mode example for the Claude API, running subtask prompts as parallel subagents. It keeps at most `MAX_TOTAL_SUBTASKS` prompts and has no more than `MAX_CONCURRENT` (10) in flight; the PHP port runs them sequentially. Each prompt passes through the journal, a JSON file of earlier results.

```python
subtasks = all_subtasks[:MAX_TOTAL_SUBTASKS]
...
return journaled(prompt, lambda: run_subagent(model, prompt))
```

An exception from one subagent is caught and becomes an error string, so the run continues.